To stop Claude acting as a departed employee in Google Workspace, an architecture firm's developer wants to clear one setting on a stored service account without retyping the rest.

The Claude Tag API (beta, Claude Enterprise organizations only) updates a credential with `POST /credentials/{credential_id}`, and omitted fields stay as they are. For `gcp_service_account_key` and `oauth2_jwt_bearer`, `auth` changes only the fields sent, and `null` resets an optional one:

```json
{"auth": {"type": "gcp_service_account_key", "subject": null, "key": "KEY_FILE_TEXT"}}
```

Here `scope` is kept. The `key` is included because changing an `auth` setting requires the secret.

Other fields work by replacement. `display_name` replaces the name, `allowed_hosts` and `path_prefixes` each replace the entire list, and for `bearer` or `basic` credentials `auth` replaces the whole object.